An investment analyst following healthcare technology has read that language models improve as they are scaled up. He wonders whether the same pattern shows up in AI built from patient records rather than ordinary writing.

Seth Hain, SVP of R&D at Epic, reported that it did in Epic's work. During his conversation with Anthropic's Jonathan Dahlberg at "The Briefing: Enterprise Agents," Hain described medical event models, which Epic was building internally and training specifically on real-world health records instead of general web text. He said, "we're seeing scaling laws apply to these models in the same way they apply to natural language models." Scaling laws describe how model performance changes as models are scaled up. The observation is Hain's account of Epic's internal models, and he followed it by saying there was "so much potential here."